**Why a paused agent can lose its pause**

An agent was paused on Tuesday, the backup dates from Monday, and after recovery the pause is gone. In self-hosted Claude Managed Agents, this is the effect of a database restore: any pause made later than the backup is reversed, along with later forced stops, archives, and deletes. The remedy is to hold back all sandboxes until those actions have been done a second time. Whoever does this work needs two things, which are administrator credentials and a terminal prepared as it would be for pausing an agent.